**Q: A job posting lists "MCP experience" next to the Claude API. Is MCP some private Claude file format?**

It's neither private nor a file format. The letters stand for Model Context Protocol, an open protocol that standardizes the way applications hand context to large language models (LLMs). The concept isn't unique to Claude. The usual comparison is a USB-C port for AI applications: a single, unified way of plugging AI models into many different data sources and tools. So the term in that posting refers to a shared standard for connecting models to outside data and tooling.